**What is Cove, and is it just another chatbot?**

Cove is a visual workspace in which users think alongside an AI collaborator, and it is set up differently from traditional chatbots or AI assistants. It provides a canvas-like environment, meaning an open surface where ideas can be explored visually and non-linearly. The customer case study on claude.com describes this design as mimicking natural thought processes. Cove is built on multiple Claude models, which it combines into a thought partner meant to help people work through complex projects and ideas.